**Minutes: go/no-go meeting on requesting Anthropic's connector review**

*Subject:* sign-up from your connector, the Signing in with Claude beta feature in which Claude offers **Continue with Claude** to people who add our connector.

**1. Sequence.** Tomas confirmed that the earlier stages are done in order: setup and a check on the test server, then deployment to the authorization server that our listing uses and a run on the claude.ai test page. The review request comes last. He reminded everyone that testing and review concern the live server's OAuth app, not the test app.

**2. App state.** A request is usually made when the app is **Active**, **Who can link** reads **Any Claude user**, and no other review is open, an earlier connector request included. Ours is **Active**, so publishing from **Testing** isn't needed, but it's still limited to our organization. *Action:* Mei opens it to other people.

**3. Login page.** The Claude sign-in button must be visible to everyone, because people who sign up through the dialog box need it to sign in again. *Action:* Tomas.

**4. Who submits.** One Claude account needs both the Admin role in the Claude Console organization and a listing-managing role in the claude.ai organization that owns the listing. Mei's claude.ai Admin role can't manage listings, and a custom role might not work. On Team or Enterprise plans the advice is Owner or Primary owner, so Arjun, an Owner and a Console Admin, will submit.

**5. After approval.** When the **Sign-up with Claude** status reads **Live**, users get the dialog box within about 2 hours. Mei tests from the listing as soon as it appears. Turning it off requires Anthropic support and about 2 hours more.

**Decision:** no-go until items 2 and 3 close.